**Q: Why would the order of my tools or a timestamp in the system prompt matter for Claude's prompt caching? The meaning of the prompt is the same.**

The cache compares bytes. Prompt caching in the Claude API is a prefix match: any byte change anywhere in the prefix, the leading part of the request, invalidates everything after it. A `datetime.now()` value or a UUID in the system prompt, unsorted `json.dumps()` output, or a varying tool set can each break caching silently.

Three habits follow from this rule: freeze the system prompt, keep the tool order deterministic, and place volatile content carefully, since whatever comes after a changed byte is invalidated. To check the result in the Python SDK, read `response.usage.cache_read_input_tokens`. A zero across repeated requests that should share an identical prefix points to one of these invalidators.